**Q: What's the first thing I'll see when I run setup for the law-student plugin?**

The `cold-start-interview` skill, which handles setup for the `law-student` plugin in Anthropic's GitHub repository anthropics/claude-for-legal, tells Claude to show a short preamble before anything else. It should run 3-4 short lines and nothing more. Its opening line states the audience: "`law-student` is for law students studying for class or the bar." If that isn't your area, the same line sends you to `/legal-builder-hub:related-skills-surfacer`. The rest of the preamble describes the 2-minute and 15-minute setups and asks which one you want. The longer orientation about what the plugin maintains comes only after you have picked.